**Keep the fallback model's reply when you resend**

A reply written by a fallback model stays in the conversation even though the Claude API didn't store it on the message thread (beta). Resend everything: the earlier turns, that reply, and the message you want to add. Then run your checks again on the result, looking for a refusal, a schema failure, or another `fallback_message` entry in `usage.iterations`. Continue requests can resume from a response `id` when that entry is absent. The resend is a create request, and the beta header it must keep is `server-side-fallback-2026-07-01`.